**No microphone toggle for your terminal on macOS**

You want to speak prompts in Claude Code on a Mac, but the terminal you use has no microphone switch to turn on, because macOS doesn't list it under System Settings → Privacy & Security → Microphone. The way forward is to make macOS ask for permission again. Clearing the terminal's stored microphone permission does this: once it is reset with `tccutil reset Microphone <bundle-id>`, where `<bundle-id>` is the terminal's identifier, and the terminal has been quit and reopened, running `/voice` brings up a new permission prompt.